**Two products to check before switching providers**

At a publishing house, editors use Claude inside Microsoft 365 and the web team runs Claude Code in terminals. Henrik, the administrator, plans to move the desktop app's inference to the company's AWS bill and assumes that everything else will follow.

It won't. Before he saves **Claude Platform on AWS** as the provider for Claude Desktop on 3P in the Enterprise Admin Console, Henrik needs to check whether his organization manages these two products from the console:

- **Claude Code outside Claude Desktop** doesn't use this connection. It uses the provider and credentials that the computer sets. If the computer sets no provider, Claude Code doesn't start.
- **Claude for Microsoft 365** is an add-in that can't connect through this connection.

If the console manages Claude Code, Henrik looks for web team computers that set no provider of their own before he clicks **Save changes**.